**Reference card: reading tool output and progress in the Claude Agent SDK for TypeScript**

A tool's output does not always mean that the work behind it has finished. The entries below show which type or field a TypeScript consumer reads for each situation, and the version that introduced it.

| Where | What was added | Meaning | Version |
|---|---|---|---|
| `SkillToolOutput` | `background: true` | A forked skill was dispatched as a detached background agent | 0.3.218 |
| `tool_progress` messages | Optional `subagent_type` and `subagent_retry` | A client can show a subagent waiting out an API rate-limit retry | 0.3.214 |
| `BashToolOutput` | `timedOutAfterMs` | The command was auto-backgrounded on timeout | 0.3.210 |
| Agent tool result | The type `AgentToolCompletedOutput` | A published SDK type for the structured result | 0.3.207 |

The Skill and Bash entries both involve background work, but for different reasons. A skill reports `background: true` because of how it was dispatched, while a Bash command has `timedOutAfterMs` set because it reached its timeout and was moved to the background automatically.

The `tool_progress` fields describe waiting, not a result. Since both are optional, an interface should display a retry notice only when the retry information is present.

`AgentToolCompletedOutput` matches the object that the Agent tool emits exactly, so a project on 0.3.207 or later can use the published type in place of a hand-written interface.